**Briefing: four control fields on `ExecuteStatement`**

Beyond the SQL and the connection details, the Amazon Redshift Data API action `ExecuteStatement` accepts fields that govern retries, notification, session reuse and output format. The redshift-api skill in Anthropic's claude-tag-plugins repository shows them together in a request body:

```json
{
  "WithEvent": false,
  "ClientToken": "c2f0...-idempotency-uuid",
  "ResultFormat": "JSON",
  "SessionId": "optional-existing-session",
  "SessionKeepAliveSeconds": 300
}
```

**Retries.** `ClientToken` is an idempotency key, meaning a value that lets a repeated request be recognized as the same one. It is 1–64 characters long. A retry that carries the same token within 8 hours gets the original statement `Id` back, and the statement does not run twice.

**Notification.** With `WithEvent: true`, an EventBridge event is published when the statement finishes.

**Sessions.** `SessionKeepAliveSeconds` accepts values from 0 to 86400 and opens a reusable session. The response includes a `SessionId`. Later calls that pass it run in that same session, where temp tables, `SET` state and the like are reused.

**Format.** `ResultFormat` defaults to `JSON`, and the alternative is `CSV`. Choosing `CSV` changes the retrieval step, because the results must then be fetched with `GetStatementResultV2`. That action takes the same request as `GetStatementResult` and returns `{"CSVRecords": "<csv text>"}` chunks of about 1 MB, up to 15 MB per page, with `NextToken` paging the rest.